# How to Design a Claude Workflow

A workflow is a predefined sequence of calls to Claude aimed at a known problem or group of problems. It behaves like a recipe, with the ingredients and the steps known exactly before anything starts. This guide shows how to plan one, using the example of turning a meeting transcript into a follow-up email.

**1. Check that you can see the steps in advance.** A workflow is the right pattern when you can picture the flow of steps ahead of time. For the transcript task you can, because the same stages apply to every meeting.

**2. List the ingredients.** Write down what the flow needs as input. Here that is the transcript and the list of recipients.

**3. Split the big task into small, specific subtasks.** This decomposition is the central idea of workflow design. Instead of a single call asking Claude to read the transcript and produce the finished email, plan several narrow calls:

- The first call extracts the decisions made in the meeting.
- The second call extracts the action items and their owners.
- The third call drafts the email from those two lists.
- The fourth call checks the draft against the lists for omissions.

**4. Keep each call to one job.** The workflow pattern lets Claude concentrate on a single subtask at a time, and that focus generally produces higher accuracy. If one of your calls covers several jobs at once, consider dividing it further.